# How to archive a Managed Agents deployment with curl

In Claude Managed Agents, a beta part of the Claude API, a deployment is a configured instance of an agent. It ties that agent to what it needs for running autonomously: an environment, credentials, initial events and, if wanted, a schedule. These steps archive one deployment through `api.anthropic.com`.

**1. Find the identifier.** The route is `POST /v1/deployments/{deployment_id}/archive`. Its single path parameter, `deployment_id`, is a string that uniquely identifies the deployment to archive. Put it in the shell variable `DEPLOYMENT_ID`, and put your API key in `ANTHROPIC_API_KEY`.

**2. Send the request.** The POST carries no body.

```bash
curl https://api.anthropic.com/v1/deployments/$DEPLOYMENT_ID/archive \
    -X POST \
    -H 'Content-Length: 0' \
    -H 'anthropic-version: 2026-10-21' \
    -H 'anthropic-beta: managed-agents-2026-04-01' \
    -H "Authorization: Bearer $ANTHROPIC_API_KEY"
```

**3. Check the headers.** Archive Deployment is a beta endpoint, and this command names the beta with `anthropic-beta: managed-agents-2026-04-01`. The API version travels separately as `anthropic-version: 2026-10-21`. The `Content-Length: 0` header matches the empty body, and the key goes in the `Authorization` header as a bearer token.

**4. Read the reply.** A successful call comes back with HTTP status 200. The JSON body is a `BetaManagedAgentsDeployment` object, which is the API's representation of the deployment. Comparing its `id` with the value of `DEPLOYMENT_ID` shows that the reply concerns the deployment you meant.